**I've got a folder of scripts and a `README.md` that explains them. Does that already count as an Agent Skill for Claude?**

Not yet. Every Agent Skill requires a file called `SKILL.md` that has YAML frontmatter, and the frontmatter must supply two fields, `name` and `description`:

```markdown
---
name: csv-cleanup
description: Removes duplicate rows and normalizes column headers in CSV files. Use when the user asks to clean or deduplicate CSV data.
---
```

The `description` has three format rules: it can't be empty, it can't exceed 1,024 characters, and it can't contain XML tags. Its content has a rule too. It must state what the Skill does and also when Claude should use it, which is why the example above has one sentence for each.